Per-case scores and per-case transcripts are all that the claude-api skill's eval report requires from a baseline-only eval, meaning one where no changed version of the Claude app exists yet. Scores, along with tags and performance fields, go into `results.jsonl`. Transcripts go into `traces/<id>_rep<k>.json`. Producing both for each variant is the responsibility of the eval runner. Files such as `change.md` and `change.patch` become relevant only after a `v1/` directory is added.